**Does Hermoso's Claude plugin score creators so the best ones show up first?**

It does not. With the Hermoso Creators & Affiliates plugin, a brand can find creators who post about its niche, and the results are listed alphabetically. Each creator appears with their public counts, and the plugin's Claude marketplace listing states that there is no rating. A creator's place in the list therefore reflects alphabetical order, not a judgment of quality. The plugin also lets the brand keep a shortlist of creators from what it finds.